**Why Cowork events show no prompt text or responses**

With a current version of Claude Desktop, the OpenTelemetry events from Claude Cowork (Team and Enterprise plans) arrive as metadata only, omitting what users typed, what Claude answered, and the inputs given to tools. That is the default behavior. An organization that wants this content should make sure its collector satisfies its own policies for logging such material. It turns on content capture by using a device management tool to deploy the `otlpContentCapture` device policy.